**Messages between my Claude Code sessions sometimes seemed to vanish even though nothing complained. Has that been addressed?**

Two such cases were fixed in consecutive releases of Claude Code, both in `SendMessage`, the tool for cross-session messaging. Version 2.1.235 dealt with size: a message too large for cross-session delivery is now refused up front, where before it was silently dropped. Version 2.1.236 dealt with bursts: once a rapid run of messages would exceed what the receiving session's inbox accepts, `SendMessage` refuses further messages to that session up front. Previously it reported them as sent while they were actually being dropped.